The head of a small translation team is tired of machine drafts that her translators throw away. Before trying another tool, she wants a number showing how often professionals actually keep what the machine proposes.

The Lokalise case study on claude.com gives such a number. It reports that Lokalise, a localization platform, achieved an 82.6% AI suggestion acceptance rate with Claude 3.5 Sonnet, outperforming other frontier models.

The measure relates to how Lokalise presents machine output. Claude generates AI suggestions in Lokalise's Expert Editor, and translators can accept, modify or reject each one. Lokalise found that Claude's outputs were more natural and context-aware, which led to higher acceptance rates and less post-editing effort for translators. The 82.6% figure belongs to Claude 3.5 Sonnet as Lokalise used it.